Leading a Claude deployment inside their own organization is how engineers in Anthropic's Claude Frontier Academy move on from the simulated enterprise of their 4-day intensive. The work lasts 12 weeks, and it comes with mentorship organized by cohort and with support from Anthropic engineers. This period is the residency stage of the Frontier Deployed Engineer Residency.